Claude Code treats asking the user a question as an action that deserves its own tool. With question-asking promoted this way, Claude Code can render the question as a modal, present options, and block the agent loop until the user answers. Developers building agents on the Claude API can read this as an example of rendering, one of the reasons to promote an action to a dedicated tool: some actions benefit from custom UI.